Below the working directory, an empty or missing dangerous directory such as `.vscode` can still be filled by a sandboxed Linux command, because such directories are detected only when a file sits directly in them. Repository hooks are handled differently: where `hooks` is absent, an empty file occupies its place for the command's duration, blocking both hook installation and a second `git init`. Listing paths in `.gitignore` or `.ignore` conceals nothing, and a user-owned directory that cannot be read is denied entirely. These are the rules of the `ripgrep` mandatory deny scan in Anthropic Sandbox Runtime (srt).